**One edit and one extra flag replace the tunnel token**

Replacing the token on a tunnel provisioned through Workload Identity Federation (programmatic access) takes two actions in Anthropic's Helm chart. MCP tunnels on Claude Platform are in research preview. The edit raises a counter in `values.yaml`, named `tunnel.tokenVersion`. The flag is needed because regular upgrades leave the chart's setup component idle; it re-runs only when forced by `--set setup.force=true`.

```bash
helm upgrade mcp-tunnel \
  oci://us-docker.pkg.dev/anthropic-public-registry/charts/mcp-tunnel \
  --version 2.1.0 -n mcp-tunnel -f values.yaml \
  --set setup.force=true
```